Processing returns, generating reports and answering product questions each stay within one domain, and a single agent handles them efficiently. Employee onboarding, compliance workflows and standard analysis tasks cross several domains yet follow steps that can be mapped out, which suits sequential or parallel workflows. Strategic analysis, research projects and system troubleshooting are complex and open-ended, which points to multi-agent architectures. This matching of problem complexity to design is part of the decision framework in Anthropic's guide "Building Effective AI Agents."